**Comparing the three output formats of the payroll-prep run sheet**

Anthropic's Small Business plugin has a payroll-prep skill whose run sheet is what an owner reads before approving payroll. The skill defines three output formats, and they differ in detail and purpose.

| Format | What it contains | Purpose or condition |
|---|---|---|
| Chat summary | Totals block, variance line, cash line and flag count | Condensed view of the run |
| XLSX run sheet | One row per person per pay type, plus a detail tab with every punch | Lets the owner or their bookkeeper audit any line |
| Manual-entry sheet | The same data, in the order the owner's provider asks for it | Produced when no payroll connector is present |

The chat summary has four parts. Its totals block lists the pay period, the pay date, the number of people, regular hours, overtime hours, PTO hours, gross wages, employer taxes, total cash, the prior period's amount with its percentage change, and the number of open flags. The variance line explains a large change from the previous period, the cash line sets the run against the money available, and the flag count tells how many noted problems remain.

The XLSX file is the format for checking a figure. Rows are split by both person and pay type, and the detail tab keeps every punch, meaning each recorded clock-in or clock-out.

The manual-entry sheet is for an owner who has to type the run into a payroll provider by hand. Its layout follows the provider's own sequence, and the skill's stated aim is that keying it in is "transcription rather than translation."